**Our deploy script kept running after I told Claude the async tool call had failed. Bug in the Claude API?**

That's expected behavior. An async tool call is one whose work goes on in your application while Claude holds a result that says `running`. A `failed` `tool_result` is a message to Claude and nothing more: it says that the call has ended. It has no effect on the script, build or process behind the call.

Treat an early exit as two tasks. One is stopping the work, which your own code has to do with whatever cancel mechanism your job runner has. The other is writing the `failed` result, so that Claude stops expecting an outcome. Doing the second never accomplishes the first.